# Troubleshooting: `claude mcp add --web` didn't behave as expected

These entries cover `claude mcp add --web` in Claude Code, which adds a remote MCP server to your claude.ai account as a connector. It needs a claude.ai login and v2.1.330 or later (Pro, Max, Ultra) or v2.1.332 or later (Team, Enterprise).

### The command ended at once and no browser appeared
Read the output. If it says `already connected` or `needs no sign-in from you`, this is normal and nothing remains to do on claude.ai. Go straight to loading the tools, described in the last entry.

### It printed a link and instructions, then exited
This is also normal. The command skips waiting when Claude ran it for you, when its input or output was piped, or when you're in a cloud session. Open the link, finish on claude.ai, and then load the tools.

### No browser opened over SSH
Visit the printed link yourself. On claude.ai, use the same account and organization that Claude Code is signed in to. The command displays them when it has them.

### The claude.ai page has no Connect option
On a Pro, Max, or Ultra plan, when your account already has a connector at that address, the command tells you to finish connecting, either by signing in on the opened page or through claude.ai/customize/connectors. If Connect is absent and the command is still waiting, press Enter. That tests whether the server works with no sign-in.

### The connector is connected, but its tools aren't in your session
Load them with `/reload-plugins`, which reloads connectors too, or begin a new session. Confirm the result with `/mcp`, where the connector should be listed.